Read-only does not mean metadata-only on Claude Platform on AWS. The routes that download content are mapped to the same AWS IAM actions as the routes that describe the resource, so someone granted read-only access can pull down file bytes and batch results. File content at `GET /v1/files/{id}/content` falls under `GetFile`. Batch output at `GET /v1/messages/batches/{id}/results` falls under `GetBatchInference`. Skill version content at `GET /v1/skills/{id}/versions/{version}/content` falls under `GetSkill`.